Every Friday, a warehouse coordinator spends an hour merging and renaming shipment logs. He wants that done automatically and sets up a scheduled task in Claude Cowork, meaning a task that Claude runs on a schedule without him watching. His instinct is to aim it straight at the real logs. The safer route for any new Cowork workflow is to test it on copies first. He duplicates the shipment data into a separate folder and lets the first run go against that copy. Then he checks what happened: which files were changed, and whether the result matches what he intended. Only once he has seen the task behave does he point it at the live folder. A misread instruction in that first run then damages a duplicate, not the logs he depends on.